**Q: I'm new to Claude's Compliance API. I assumed the support routing setting for our organization was a true/false switch, but my parser failed on it. What does it actually contain?**

The support contact routing mode is a string drawn from a fixed set of values, not a boolean. In the feed from `GET /v1/compliance/activities`, a change to it appears inside a `claude_organization_settings_updated` activity as an `updates` entry of type `support_contact_mode`. Its `current_value` (after the change) and `previous_value` (before the change) are each `"ai_support_only"`, `"human_support_restricted"`, `"unspecified"` or null, and either field may be absent.

```json
{"type": "support_contact_mode", "current_value": "human_support_restricted", "previous_value": "ai_support_only"}
```